**Isn't Claude Code separate from Google Cloud? I figured our developers would need some other arrangement for it.**

Claude Code can be used with your Google Cloud project through Claude Models on Google Cloud (Anthropic managed). That offering is the Claude API, run by Anthropic, with Google Cloud handling access and billing. Setup steps and feature availability for Claude Code are at https://code.claude.com/docs/en/claude-models-on-google-cloud-anthropic-managed, so check there for the Claude Code features your developers rely on. The same offering also provides the Messages API, the Models API, and Claude Managed Agents. Its administration and compliance features cover workspaces, user profiles, reporting and compliance APIs, encryption keys, and data handling options.